A restaurant owner wants a menu in Word with a thin line between courses and a row of dots running from each dish to its price at the right edge. The tempting shortcuts are a skinny table for the line and typed periods for the dots. Anthropic's docx skill rules out both when building with docx-js, the `docx` npm library. A horizontal rule should be a paragraph bottom border, not a table. For dot leaders, or any text right-aligned on the same line, it says to use a `PositionalTab` inside a `TextRun`, with these settings:

```js
alignment: PositionalTabAlignment.RIGHT,
leader: PositionalTabLeader.DOT
```

Literal `.` characters and padding with spaces are what the skill tells Claude to avoid.